**Q: What sections go in a binder-gauntlet validation dossier?**

The binder-gauntlet skill, from the anthropics/life-sciences repository, has Claude write a markdown dossier on designed protein binders that covers nine topics:

1. Binding evidence beyond the design objective, with controls and the consensus call
2. Function/blocker
3. Specificity and species cross-reactivity
4. Robustness
5. Native context
6. Developability per design
7. Interface metrics (uncalibrated)
8. Candidates set aside and why
9. Not checked and why

The first seven topics report what the checks found. The last two record which designs were dropped and which checks were never run, each with its reason. The consensus call in topic 1 is the result of a pass rule stated before looking at the scores and applied uniformly to all designs.